Giving Claude access to an API and telling Claude what the API does are two separate steps in Claude Tag. Connecting an OAuth 2.0 authorization server handles access, since Claude receives tokens for your APIs from it. For the second step, an admin writes a short description, for example:

```text
The internal orders API is at https://api.example.com; see GET /openapi.json for what it offers. Authentication is already set up.
```

That text, with your own API and host in place of the example, belongs in the custom instructions of the scope where Claude will use the APIs.